**I've always struggled with this: how is a statement of facts supposed to persuade without arguing? How does the brief-section-drafter skill handle it?**

The skill, in the litigation-legal plugin of Anthropic's claude-for-legal repository, describes the statement of facts as "advocacy through selection and sequence, not argument." Claude is told to keep the order chronological unless there is a reason to depart from it. Framing comes from choices about emphasis: which facts lead, which get a single line, and which are omitted because they are neither necessary nor helpful. Argument stays out. The skill draws the line with a pair of sentences: "The contract unambiguously required X" is argument, whereas "The contract stated 'X.'" is fact.